Knowing which of several approaches to a Claude prompt works better depends on having a reliable way to measure effectiveness. With such a measure in place, each prompt engineering technique for writing and improving prompts can be tried and its improvement gauged. For this reason the measuring discipline, prompt evaluation, is the one to learn first, ahead of the engineering techniques.